# Worked Example: Exit Interviews with Perspective AI and Claude

Consider a hypothetical customer success manager at a subscription software company who has added the Perspective AI connector from the Claude marketplace. Perspective AI conducts customer research through AI-moderated interviews.

The manager begins by describing the question to Claude: "Why are customers cancelling?" That is the starting input the connector's listing calls for. Given the question, Claude can design the study, write the guide that the interviews follow, set the structured fields to capture, and launch it.

The request matches one of the listing's typical uses: exit interviews with customers who cancelled, with the fixes ranked by revenue at risk.

During the study, suppose a former customer says only, "It wasn't working for us." A survey would record that line and move on, since a survey collects whatever the question happened to ask. According to the listing, the Perspective AI interviewer instead holds a real conversation with each person and follows up when an answer is vague, so an answer like this one would draw a further question. The manager receives both the quotes and the structured data behind them.

The same sequence applies if colleagues bring other questions from the listing's typical uses. A sales lead could ask for win/loss interviews with recent buyers and lost deals. A product manager could ask for onboarding and activation research with new users.